Speakers of Chinese, English, French, German, Italian, Japanese, Portuguese, Russian or Spanish can currently write a personal guide to their warning signs, coping steps and supportive contacts in that language. The tool for doing so is the digital safety plan that the nonprofit Koko provides and that Claude may show among its crisis support resources. A language missing from this list may arrive later, because new ones are added on a regular basis.